Legacy manual extended thinking, a `thinking` object with `type: enabled` plus a `budget_tokens` value, is unsupported on Claude 4.7 and later models. The Claude Messages API answers such a request with a 400 error. The supported replacement is adaptive thinking, `type: adaptive`, in which Claude determines when and how much to think. Depth is then steered by `effort` inside `output_config`, and no token budget is sent. A corrected request body for Claude Opus 4.8:

```json
{
  "model": "claude-opus-4-8",
  "max_tokens": 16000,
  "thinking": {"type": "adaptive"},
  "output_config": {"effort": "high"},
  "messages": [{"role": "user", "content": "Find the race condition in this scheduler design."}]
}
```